`allowedEgressHosts`, the egress allowlist of Claude Desktop on third-party (3P), doesn't cover everything that runs in a Code session. Three kinds of component run outside Claude Code's sandbox: hooks that run a command, local (stdio) MCP servers, and Claude Code mods. Since the sandbox doesn't contain them, they can reach any host that the network allows, whichever hosts the list holds.